Host lifetime decides whether manual cleanup follows a killed worker in self-hosted Claude Managed Agents (beta). If each sandbox serves one session and is thrown away afterward, nothing needs removing. A host that stays up across sessions is different: a worker killed ahead of its teardown leaves the memory store's directory behind, and it has to go before another session attaches that store. Look for it under `/mnt/memory/`.